"Claude for Nonprofits: An Admin's Guide to Data Handling and AI Policy", an on-demand webinar from Anthropic, includes rollout among its topics. It goes through the few steps needed to roll things out at a nonprofit. The webinar also provides a short note that the admin in charge of Claude settings can send to staff when inviting them.